Before a large refactor, Priya, a developer at a publishing house, wants a local copy of the packaged files from an earlier release of her team's add-on, so she can compare old and new behavior side by side. She needs the files as they were saved, with nothing repackaged.

The Claude API's organization endpoints offer Download Plugin Version Archive for this:

```
GET /v1/organizations/plugins/{plugin_id}/versions/{version}/content
```

She fills in `{plugin_id}` with the Plugin's ID and `{version}` with the version she wants. The `/content` suffix distinguishes this call from the one that retrieves a version, `GET /v1/organizations/plugins/{plugin_id}/versions/{version}`. What comes back is that one version's `.zip` archive, exactly as stored, which Priya can unpack and diff against her working copy.